**No branching needed on the handler's return type**

"clicked at (500, 400)" is a string, while a screen capture is a list with an image block in it. Python code that processes computer use calls (`computer_toolset_20260801`) on the Claude API doesn't have to check which one it received:

```python
result["content"] = handle_computer_action(block.name, block.input)
```

In this line, `handle_computer_action` is your dispatcher, `block` is Claude's `tool_use` block, and `result` is the reply being built. One assignment covers `screenshot`, `left_click` and `type`, because a string and a list of content blocks are both valid for the `content` field of a `tool_result`.